Designing the database for a tool that runs coding agents on a bakery chain's ordering site, a Go developer must decide what to save so that a repository's token can be changed later. Her first draft stores only the repository address.

Updates in Claude Managed Agents, whose GitHub access is beta and needs the `managed-agents-2026-04-01` header, address a repository by its resource identifier. Every resource on a session has an `id`, written `ID` in Go and C#. There are two ways to get it. The session creation response returns it, so she can record it at that moment. Alternatively, `GET /v1/sessions/{session_id}/resources` lists the session's resources later; in Go the matching method is `client.Beta.Sessions.Resources.List()`. Saving the session ID is therefore enough to look the resource `ID` up again when a token rotation comes due.